# Decision guide: counting the cost of self-hosting your agent's sandbox

In Claude Managed Agents (beta), a sandbox is the isolated workspace where an agent runs commands and works on files. A cloud environment, the default, has Anthropic run that sandbox. A self-hosted sandbox moves it onto your infrastructure, where a program you run, called a worker, carries out the agent's bash and file tool calls. Before you choose self-hosting, answer the questions below.

**Can your team operate the worker hosts?** Self-hosting makes you their operator. Four jobs become yours: hardening the sandbox image, controlling network egress, storing and rotating the environment key that the worker authenticates with, and keeping sessions isolated from one another. On Claude Platform on AWS and Claude Models on Google Cloud (Anthropic managed), the worker uses the platform's credentials rather than an environment key.

**Do your sessions attach files or repositories as resources?** The `file` and `github_repository` session resources belong to cloud environments. With self-hosting, you stage input files yourself and you mount your own GitHub repository.

**Does the agent depend on repository skill discovery?** That feature comes with a cloud environment, and a self-hosted sandbox gives it up.

**Do you keep environment variable credentials in vaults?** Those are also a cloud environment feature that a self-hosted sandbox lacks.

**Does the agent assume that languages and utilities are already there?** A cloud sandbox ships with preinstalled runtimes and packages. A self-hosted sandbox contains whatever your worker provides and nothing more.

If several answers point to cloud features and your tools have no need to run on infrastructure you control, stay with the cloud environment. If they must run there, for example to reach internal services that aren't publicly routable, each item above becomes work to plan for.